One repository can hold both a Claude Code plugin and the marketplace catalog that publishes it. For a plugin whose `plugin.json` manifest is named `deploy-helper`, the catalog gets a single entry carrying that same name, and the entry's location is the root of the repository. The root is written as `"./"` in the `source` field. This catalog is saved as `.claude-plugin/marketplace.json`, next to `plugin.json` in the same directory:

```json
{
  "name": "your-marketplace",
  "owner": { "name": "Your Name" },
  "plugins": [
    { "name": "deploy-helper", "source": "./" }
  ]
}
```